**`display_name` must be unique among custom skills**

`display_name` is the human-readable name passed to `client.skills.create` in the Anthropic Python SDK, and two custom skills cannot share one. The Claude Cookbook custom skills tutorial (October 15, 2025) treats an upload error containing "already exists" or "cannot reuse" as a name collision. It offers two remedies: remove the existing skill before uploading again, or pick a different `display_name`. Here `result` is the dictionary from the tutorial's `create_skill` upload helper:

```python
if "already exists" in str(result["error"]) or "cannot reuse" in str(result["error"]):
    print("A skill with this name already exists.")
```